Making TikTok Spark ads from existing posts, uploading videos and images, and working with direct message and WhatsApp ads are among the jobs that one Claude plugin component lists. Smart+, lead forms, identities, pixels and events, campaigns, ad groups and ads are named in the same description. These belong to `tiktok-ads`, one of six platform components in Social Ads by OG, a Claude marketplace plugin.